Problems can come up partway through moving a Claude API application to one of the latest models. Suppose a developer is following the Claude Sonnet 5.6 migration guide to upgrade from an earlier Claude version and runs into an issue. For trouble of that kind during a Claude Platform migration, the developer can contact Anthropic support and ask for help.